**Q: The Building blocks scripts in `anthropics/cwc-workshops` keep mentioning Sutro. I assume that's a real Anthropic customer and I need its data for the code to work?**

Neither is the case. Sutro is a made-up robotaxi company in San Francisco, and it supplies the sample story that all six Building blocks programs share so that the prompts aren't toys. In the story, fourteen of Sutro's cars stop in-lane at Fell & Masonic on a Saturday night, just before a festival lets out.

You don't need the story to use the code. The workshop README says you can swap in your own data "and the shape holds."